**Which Lightbringer tools deal with inventions? I believe there are eight.**

Eight is right. The Lightbringer plugin for Claude, which handles patent and invention management, has these tools with "invention" in their names:

- `create_invention`
- `get_invention`
- `get_invention_feedback`
- `get_invention_template`
- `list_inventions`
- `submit_invention`
- `update_invention`
- `validate_invention`

Only `list_inventions` uses the plural form. The names line up with what the plugin offers for invention disclosures: drafting against the Lightbringer authoring template, validating against the schema, updating, submitting for review, and getting structured feedback from Lightbringer's patent-analysis suite.